**`data.id` in Claude API beta webhook events (deprecated)**

The `id` field inside the `data` object of a Claude API beta webhook payload is a string holding the ID of the resource named by the prefix of the data's `type`. For `session.created` the prefix is `session`, so `data.id` is a session ID; for `agent.archived` it is an agent ID. The field is deprecated. Its replacement is the field named for the event's resource, such as `session_id` on a session event.